# The `start` Skill in Anthropic's Productivity Plugin

Anthropic's productivity plugin, published in the anthropics/knowledge-work-plugins GitHub repository, is designed primarily for Cowork, Anthropic's agentic desktop application, and also works in Claude Code. Its `start` skill, invoked as `/start`, initializes the plugin's task and memory systems and then opens a unified dashboard. The skill is intended for three situations: setting up the plugin for the first time, bootstrapping working memory from a task list the user already keeps, and decoding the shorthand in a user's todos, such as nicknames, acronyms and project codenames.

The instructions begin with an inventory. Claude looks in the working directory for four items: `TASKS.md`, which is the task list; `CLAUDE.md`, which holds working memory; `memory/`, the deep memory directory; and `dashboard.html`, the visual UI.

What happens next depends on the gaps. A missing `TASKS.md` is created from the standard template in the plugin's task-management skill. A missing `dashboard.html` is copied from `${CLAUDE_PLUGIN_ROOT}/skills/dashboard.html`. Both files go in the current working directory.

The two memory items are handled differently, because they are filled in from what Claude learns about the user's workplace. When `CLAUDE.md` and `memory/` do not exist, the skill treats the run as a fresh setup and begins its memory bootstrap workflow, which comes after the dashboard step. That workflow runs only under this condition. If memory has already been initialized, the skill just opens the dashboard.